The `traceparent` and `baggage` headers that the Anthropic TypeScript SDK sends with its requests come from whichever OpenTelemetry propagator has been registered globally. Creating and registering a tracer provider is not enough to supply one when that provider is the `TracerProvider` class of `@opentelemetry/sdk-trace`, because the class leaves propagator registration to the application. The extra step that fills this gap is `propagation.setGlobalPropagator(...)`, called on the `propagation` object exported by `@opentelemetry/api` with the propagator instance as its argument.